**Polling script or direct WebSocket connection**

A server that already pushes its events over a WebSocket needs no polling script, because Claude in Claude Code can open the socket itself. Most other things are watched differently: Claude writes a short script, starts it in the background, and is handed every output line when it appears. Both approaches belong to the Monitor tool, which lets Claude react to changes without pausing the conversation.